# Retrospective: why our cache hit rate swung between runs

**What we ran.** A literary-analysis job on the Claude Message Batches API, built in Python with `client.messages.batches.create(requests=[...])`. It followed the documented caching pattern: `Request` objects such as `my-first-request` and `my-second-request`, each using `claude-opus-5-6` with `max_tokens=1024` and an identical `system` list. One user message requested the book's themes, the other a summary.

```python
system = [
    {
        "type": "text",
        "text": "You are an AI assistant tasked with analyzing literary works. Your goal is to provide insightful commentary on themes, characters, and writing style.\n",
    },
    {
        "type": "text",
        "text": "<the entire contents of Pride and Prejudice>",
        "cache_control": {"type": "ephemeral"},
    },
]
```

**What we expected.** Batches support prompt caching (reuse of content marked with `cache_control`), and the caching and batch discounts can stack. We assumed the combined saving would be the same every time.

**What we had missed.**

1. Hits are best-effort. Batch requests run asynchronously and concurrently, so no request is guaranteed a cache hit, and lower cost and processing time are possibilities only.
2. Wide variation is normal. Typical hit rates span 30 percent to 98 percent, depending on traffic patterns.
3. Our submissions came in small bursts with long idle gaps. Cache entries have a 5-minute lifetime, and gaps of that length let them expire.

**What we changed.** Requests now go out as a steady stream, which keeps entries from lapsing and raises the chance of hits. The shared `system` list stayed as it was. Cost reports now present caching savings as a range instead of one number.